Field technicians using a voice-driven repair helper stand beside broken equipment waiting for an answer. The budget for the Claude API is comfortable; the pauses are the complaint. A teammate suggests running the cost review anyway, reasoning that leaner means faster.

That reasoning can backfire, because several cost levers add latency. Batch processing does so above all, and re-running failures at higher effort does too. When response time rather than spend is the constraint, the claude-api skill offers `latency-optimize`, the sibling workflow to `cost-optimize`, and it is the one this team should run.

`cost-optimize` remains the choice when cost per completed task is the problem. If the repair helper later faces both a spending limit and a speed target, the team should report seconds beside dollars.